**Tines and the accessibility problem in workflow automation**

Tines is a medium-sized software company based in Europe. Its product is a workflow orchestration and automation platform on which security and IT teams build, run and monitor their most important workflows. The company uses Claude in Amazon Bedrock to put complex automation within reach of non-technical users while keeping enterprise-grade flexibility and security.

Anthropic's case study of Tines frames the underlying problem as a trade-off. With traditional automation tools, it says, security and IT teams have two choices. They can adopt a powerful platform that requires engineering expertise, or they can adopt a simple tool that cannot handle complex, multi-step security operations. According to the case study, Tines removes the trade-off by pairing no- and low-code simplicity with enterprise-grade power, security and flexibility.

Stephen O'Brien, who leads the Product team at Tines, described the company's mission as powering "the world's most important workflows." In his account this means helping teams across a workflow's full lifecycle, which has three parts: teams build and iterate on workflows, run them operationally in the background, and monitor them over time to make sure that they are healthy.

Claude appears in three features of the platform. Automatic Transform Mode is powered by Claude Haiku, while Workbench and Agents are both powered by Claude Sonnet. The first handles data transformations, the second is a chat copilot, and the third runs agentic workflows.